Claude Managed Agents offers its agent toolset, the built-in tools Claude calls on its own during a session, on three platforms: the Claude API, Claude Platform on AWS and Amazon Bedrock. Each platform delivers it through the Managed Agents API, in beta and for all models. The platforms differ in a single respect. The `web_fetch` and `web_search` tools are missing on Amazon Bedrock and present on the other two.